**I want each failed Claude call in our Node service to log a status, but I'd rather not write a branch per error kind. Do the TypeScript SDK's errors share anything?**

They share a base class. In `@anthropic-ai/sdk`, every typed error class extends `Anthropic.APIError`, which has a typed `status` field, so a single check covers the logging:

```typescript
if (error instanceof Anthropic.APIError) {
  console.error(`API error ${error.status}:`, error.message);
}
```

When you later want different reactions, the subclasses include these three:

- `Anthropic.BadRequestError` signals a bad request.
- `Anthropic.AuthenticationError` signals an invalid API key.
- `Anthropic.RateLimitError` means you were rate limited and should retry later.

Each of them inherits `status` from `Anthropic.APIError`. If you add branches for the subclasses, test them before the base class.